**Can a Claude 4.5 model use adaptive thinking?**

*I keep reading that adaptive thinking is better, so I was about to delete `budget_tokens` from my Claude Haiku 4.5 calls and switch the type. Safe?*

Leave those calls as they are for now. Claude 4.5 and earlier models support only one kind of thinking: extended thinking, where you set the budget yourself with `thinking: {type: "enabled", budget_tokens: N}`. Adaptive thinking, in which Claude determines when and how much to think, is supported on Claude 4.6 and later models and on Claude Mythos Preview. The way to get it is to migrate to a more recent model and then send `thinking: {type: "adaptive"}` in the Claude API request. Until you migrate, keep extended thinking on Claude Haiku 4.5.